**The `/deploy` example command, in sequence**

Among the sample Claude Code slash commands in the plugin-dev plugin's command-development skill (anthropics/claude-plugins-official) is `/deploy`, stored as `.claude/commands/deploy.md`. Like all of the skill's examples, its body consists of instructions for Claude: it tells Claude what to do and does not announce to the user what will happen.

**Invocation.** The user enters `/deploy staging v1.2.3`. The two values are positional arguments, which the body refers to as `$1` and `$2` and the `argument-hint` field labels in brackets.

```markdown
---
description: Deploy to specified environment
argument-hint: [environment] [version]
allowed-tools: Bash(kubectl:*), Read
---

Deploy to $1 environment using version $2
```

**Before deploying.** Three checks are listed: that the configuration for the environment exists, that the version is valid, and that the cluster is accessible. The third check uses inline bash execution, which is an exclamation mark followed by a backticked command:

```markdown
3. Verify cluster accessibility: !`kubectl cluster-info`
```

That call takes no argument, though the syntax permits one, as the skill's `/test-file` command shows with !`npm test $1`.

**Deploying.** Five steps follow in order. Claude is to update the deployment manifest with the version, apply the configuration to the environment, monitor rollout status, verify pod health and run smoke tests.

**Rollback plan.** The command tells Claude to document the current version so that it is available for rollback if issues occur.

**Last line.** The body closes with the question "Proceed with deployment? (yes/no)".